Claude Academy's course "Claude with Amazon Bedrock" teaches a two-step routine for adding a tool to a Python tool use setup that already works. First, the tool's JSON schema goes into the `tools` array sent to Claude. Second, the routing function, which maps a tool name to the Python function that runs it, gets a case for the new name. For `set_reminder`, step one adds `set_reminder_schema` to the array and step two adds this branch to `run_tool`:

```python
    elif tool_name == "set_reminder":
        return set_reminder(**tool_input)
```